A support lead spends her mornings copying customer bug reports from team channels into Jira comments, then hunting through Confluence for the matching troubleshooting page. She wants to ask Claude in the channel to do both jobs.

Connecting Atlassian Cloud to Claude Tag fits this need. In any channel where the connector is on, Claude can read, comment on, and update Jira issues, and it can read and search Confluence pages. Her admin doesn't need two setups, because one credential covers both Jira and Confluence on the same Atlassian site. The admin adds the **Jira & Confluence** entry under **Organization settings > Claude Tag > Claude's connectors**. She can then try it in a new thread:

```text
@Claude can you read PROJ-123 from Jira?
```

In an existing thread, she asks Claude to use the service by name.